**Is the Claude Tunnels API stable enough that I'll get notice before it changes?**

*I've built on plenty of APIs, and I assume Anthropic gives a deprecation period before altering the `/v1/tunnels` endpoints. Can I plan around that?*

No, that assumption doesn't hold here. The Tunnels API in the Claude API is in research preview, and it may change without a deprecation period, so you can't count on a transition period before an endpoint behaves differently.

The preview status also comes with a requirement. Requests to the Tunnels API, such as fetching a certificate with `GET /v1/tunnels/{tunnel_id}/certificates/{certificate_id}`, must include this header:

```
anthropic-beta: mcp-tunnels-2026-06-22
```